**How demand-draft treats a skipped strategic block**

The demand-draft skill in Anthropic's claude-for-legal repository drafts a demand letter from the intake file that `/demand-intake` writes. If the user skipped the intake's strategic block (the questions on leverage, tone, privilege and related risks), demand-draft honors that choice, but its pre-draft gate runs regardless. Sections that depend on strategic answers receive this marker:

```
[SME VERIFY: leverage/tone/privilege not captured in intake]
```

The `/demand-draft` command also asks a second time whether the user wants to complete the strategic block before drafting.